Three Claude API endpoints share one set of data handling terms because all of them belong to Claude Managed Agents, which is in beta. The terms rule out HIPAA eligibility, and they rule out zero data retention (ZDR) as well, apart from self-hosted Managed Agents under Legacy ZDR. The endpoints in question are:

* `/v1/agents`
* `/v1/sessions`
* `/v1/environments`